Keeping the trust of government and judicial partners shaped one Indian nonprofit's choice of AI model. "In our world, institutional trust compounds slowly and collapses quickly," said its CTO, Arghya Bhattacharya. He explained that Anthropic's handling of data and privacy matched the standards those partners require, which was part of why Adalat AI, a builder of technology for courts, chose Claude.